**Steering an on-call agent toward order of events and recent deploys**

To have an incident response agent sort out the sequence of events before it guesses at causes, a participant can add "Always establish a timeline before hypothesizing. What happened, in what order?" to the system prompt. To point its suspicion at new releases, the line is "When in doubt, suspect the most recent deploy." Both are experiments proposed in the SRE / Incident Response Agent breakout of Anthropic's `agent-sdk-workshop`.